A card charge is money that has already gone out, which is why it has no place among bills waiting to be paid. Feeds from Ramp and Expensify deliver exactly this kind of record: the merchant's name and the amount charged. The rule for Claude is stated plainly as "Not a bill. It is already paid. Never stage it into a payment run", and it comes from the intake reference of ap-processor, an accounts-payable skill in Anthropic's Small Business plugin.